When a shopper moves from browsing to checkout, a furniture store's sales assistant on Claude Fable 5.1 needs new instructions and different tools. It also needs a brief stock reminder on every turn. The developer's code overwrites `system` and `tools` and splices the reminder in and out of old messages.

Those edits fail the Claude API's prefix check, which passes a thinking block only while everything before it is unchanged. Two append-only tools do the same jobs. A mid-conversation system message changes instructions or tools, leaving `system` and `tools` as they were. A turn-scoped system message carries the reminder, and the API clears it once a later user message exists. Turn-scoped messages are in beta and require the `mid-conversation-system-clear-at-2026-08-21` header. In Python, append a fresh copy after each user message and leave earlier copies untouched:

```python
messages.append(
    {"role": "system", "content": "Check stock before recommending an item.", "clear_at": "next_user_message"}
)
```